A stamp-collection cataloguer freezes partway through an album. Its developer tries doubling the spending limit, then tripling it, and each change is refused.

The session's usage had come to include a model with no list price. A Managed Agents session budget (beta) measures spend at public list rates, so in that case it can no longer measure anything. The session can pause with a `stop_reason` of `budget_reached`, and changing the budget is rejected. The way forward is removal, shown here in Python:

```python
unbudgeted_session = client.beta.sessions.update(session.id, budget=None)
print(unbudgeted_session.budget)  # None
```

Removing the budget resumes the session. The step is one-way: a session whose budget was removed cannot be given a new one, and trying returns a 400 error, so the rest of this album runs uncapped. A capped run requires a new session created with a budget.